Kwame freelances across six client repositories on his Mac. He wants to text Claude Code from his phone whichever project is open, and he would like to set that up once.

He needs the iMessage channel plugin, installed at user scope. A channel is an MCP server that pushes events, here iMessage texts, into a running Claude Code session. Channels are in research preview, need a claude.ai login or a Console API key, and must be enabled by Team and Enterprise organizations. The iMessage plugin requires macOS and Bun.

Kwame runs `claude` in his terminal and pastes this at the Claude Code prompt:

```
/plugin install imessage@claude-plugins-official
```

In the panel that opens, he selects **Install for you (user scope)**, which makes the plugin available in all his projects. The install is done when `Plugin is now active.` appears. He then restarts Claude Code with the `--channels` flag to enable the channel.